**Pixel-area tokenization for images and PDFs (Claude API)**

Pixel-area tokenization is the way the Claude API turns an image or PDF into input tokens: the count follows the number of pixels, at roughly one token per 28×28 patch. The amount of information shown plays no part, so a sharper copy of the same picture is more expensive to send. By this approximation, a 560×560 image holds 400 patches and costs about 400 tokens. This is the current formula, and it should be verified in Claude's Vision documentation before it is used for budgeting.